In the codebase of a warranty-claims summarizer, a developer has sketched a per-request flag called "keep nothing" for the manufacturers that qualify. The product runs on Claude Models on Google Cloud (Anthropic managed), and only some manufacturers are eligible.

The workspace is the unit to design around. On Claude Platform, Claude Platform on AWS and Claude Models on Google Cloud (Anthropic managed), zero data retention (ZDR) for end customers applies to a workspace. For the models that the company's ZDR terms cover, requests are separated into two groups, for example with one workspace each:

| End customers | Data retention for their requests |
| --- | --- |
| Eligible | ZDR |
| Not eligible | Standard |

The summarizer's job becomes routing: eligible manufacturers' requests go to the workspace with ZDR, and everyone else's go to the workspace with standard retention. The scope differs elsewhere. On Amazon Bedrock, for instance, ZDR applies to a whole AWS account.